A document at index 19, the last of 20 vector-search results, reached second place for one question in the recorded Level 3 run of the Claude Cookbook's July 2024 guide to retrieval augmented generation. That selection was `[1, 19, 10]`. For another question the order was `[9, 5, 0]`, which put the first search hit third. Promotions from deep in the results into the top 3 were frequent in this run, which used Claude 3 Haiku for generation and Claude 3.5 Sonnet as the judge. The step responsible is re-ranking with Claude, implemented in the Python function `rerank_results`.